**Need a verbatim Claude API beta error for our onboarding wiki. Got one?**

*I want new hires to recognize it on sight.*

Send a Claude API request whose `anthropic-beta` header (the header that turns on experimental features) holds a name that isn't valid:

```http
anthropic-beta: invalid-beta-name
```

The response has HTTP status `400` and this body:

```json
{
  "type": "error",
  "error": {
    "type": "invalid_request_error",
    "message": "Unexpected value(s) `invalid-beta-name` for the `anthropic-beta` header. Please consult our documentation at platform.claude.com/docs or try again without the header."
  },
  "request_id": "req_011CcnGfC9fELffo2EALu4Wd"
}
```

Point out to new hires that the message quotes the rejected value in backticks. Your wiki should also mention that a valid name triggers the same `400` error when the organization doesn't have access to that beta.